After a meeting with a customer, prospect or partner, or after a renewal, implementation or internal account meeting, a user may want a recap, a list of action items, a follow-up email or an update for the CRM (customer relationship management system). The Endgame plugin for Claude assigns those requests to one skill whose follow-up is described as source-backed. Its name is meeting-follow-up.